**Q: What value goes in `skill_id` for a Skill I wrote myself? I tried guessing the folder name, since Anthropic's are just `xlsx` and the like.**

A: A custom Agent Skill is referenced by the ID that the Claude API returns when you create it, which has the form `skill_01AbCdEfGhIjKlMnOpQrStUv`. With the Python SDK, upload the directory and read `id` from the result:

```python
from anthropic.lib import files_from_dir

client = anthropic.Anthropic()

dcf_skill = client.skills.create(
    files=files_from_dir("/path/to/dcf_skill"),
)
print(dcf_skill.id)
```

Pass `dcf_skill.id` as `skill_id`, with `"type": "custom"`, in the `container` of your Messages API requests. The directory must include a `SKILL.md` file with `name` and `description` frontmatter. Once uploaded, the Skill is accessible to the entire workspace, not only to you.